Anyone who wonders whether the sample code, demos and configuration examples in the Claude Code playground on GitHub come with support can find a direct answer: they do not. They are offered as-is, and the repository holding them is declared not to be an official Anthropic product. Both statements appear at the top of the security policy, the file SECURITY.md, in the repository anthropics/claude-code-playground.